**Decision guide: choosing connectors for a Claude Tag channel**

An admin setting up Claude Tag, the beta product that adds Claude to a Slack channel, once had a single lever. Before September 24, 2026, Claude could use only the connectors an admin had attached to the channel, and Anthropic says most organizations deliberately keep that list short so that access follows the person rather than the channel. Personal connectors, which are tools linked to a member's own Claude account, widen the choice to three options:

- Provide access to a shared set of tools under an agent identity.
- Have channel members use only personal connectors, relying on existing role-based access.
- Decide tool by tool.

**Does the work run unattended?** If so, it needs shared connectors. Personal connectors don't run unattended: scheduled routines, and anything Claude starts on its own, use the connectors an admin attached to the channel.

**Does the entire channel rely on the action?** Anthropic advises shared connectors here too. Its example is an #on-call channel where Claude helps with CI triage and response. With shared connectors set up to the runbook, monitoring tools and deployment history, Claude can identify and help remediate issues, even after work hours.

**Is the work closely supervised?** Anthropic says this is the kind of work that suits a channel relying solely on personal connectors. Its example is drafting an RFP response collaboratively, which may require pulling data from pricing or other sensitive sources that are not provisioned to the entire channel. One caution holds in that setup: anything Claude posts is visible to everyone in the channel.